The `status` string on an `org_security_control_attestation_updated` activity gives the value of a Security posture attestation. In the Activity Feed of Anthropic's Compliance API, `completed` stands for Completed, `accepted_risk` stands for Accepted risk, and `control_failed` means that the control was attested as Failed. An information-only control uses the value Reviewed, which is recorded as `completed`. When the attestation was cleared, the activity has no `status`.